**Letting a Claude response ask for a function call**

A shipping application has a function that looks up parcel status, and it wants Claude API responses to be able to draw on it. What it needs back, at the right moment, is an instruction that identifies the function and carries its parameters, not a paragraph of prose. To make that possible, the developer writes a JSON schema describing the function, which gives the model its basis for deciding when and how to use it. This capability, supported by the Anthropic Java SDK, is called tool use.